# Decision guide: can a Claude Tag channel manager handle this request?

On the Enterprise plan, a channel manager configures Claude Tag (Claude in Slack) for an assigned channel without the Owner role. An access bundle groups credentials, domain entries, repository grants and plugins. A Claude Tag admin is a member with the **Claude Tag Admin** permission. Use this table to route requests.

| Request | Can the manager do it? |
| :- | :- |
| Add a repository that existing bundles don't grant | Yes, if the manager's own GitHub account is an admin of that repository |
| Add, rotate, test or remove a credential | Yes, in the bundle Claude created for the channel or one the manager created for it |
| Switch a plugin on or off | Yes, in those same bundles |
| Create a bundle | Yes, when the channel has none yet |
| Edit a bundle shared with other channels | No |
| Edit a bundle an Owner or Claude Tag admin created | No |
| Allow a new host | Only indirectly: adding a credential also allows the host it uses |
| Change domains or rules some other way | No |
| Add, change or rotate a mutual TLS, AWS or GCP service identity, or IAP credential | No, because these use Claude's own identity |
| Delete one of those identity credentials from the channel's bundle | Yes, even one an Owner added |
| Edit channel instructions | Yes, even when **Channel member edits** is set to **Block** for the scope |

The deletion row carries a risk. After a manager removes an identity credential, Claude can't reach that service until an Owner or a Claude Tag admin puts the credential back.